For years, a pet food company has printed a cartoon dog on every bag, and its marketing director would like that character to be the one answering customers online. A neutral, generic assistant would clash with the playful voice the company uses everywhere else.

Companies using Chatbase, the customer support platform built with Claude, can customize their AI agent's personality and tone. Founder Yasser Elsaid pointed to exactly this use in Anthropic's case study on the company: "A few people use their AI agent as their brand mascot to communicate with customers." By his account it is a few customers who go as far as a mascot, but the underlying ability to set personality and tone is what lets the director give the agent the dog's voice.